Aiko joined a team whose local copy of an older skill revision has gone missing. The revision is still registered with Anthropic's API, and she wants a Go utility that saves its contents to disk so that she can compare it with the current one.

She can use `client.Beta.Skills.Versions.Download`, a beta method of the Anthropic Go SDK. It calls GET /v1/skills/{skill_id}/versions/{version}/content. After the context, it takes the `version` string (not the skill ID) and an `anthropic.BetaSkillVersionDownloadParams` value.

```go
// params is an anthropic.BetaSkillVersionDownloadParams
resp, err := client.Beta.Skills.Versions.Download(ctx, version, params)
if err != nil {
	return err
}
defer resp.Body.Close()
_, err = io.Copy(dest, resp.Body) // dest is an io.Writer
```

Unlike `Versions.Get`, which returns a typed `*anthropic.BetaSkillVersion`, `Download` returns a raw `*http.Response`. Aiko handles it with Go's standard library, as with any other HTTP response.